The context window and the Agent Platform payload limit are separate ceilings on a request to Claude Models on Google Cloud (Google managed). The first is counted in tokens: 1M for Claude 4.6 and later models and for Claude Mythos Preview, and 200k for other Claude models. The second is counted in megabytes, with request payloads limited to 30 MB. Large documents or a high number of images might bring you to the 30 MB mark while tokens are still available.